**I thought `claude -p` jobs on a third-party provider start in auto mode automatically. Ours did, with `DISABLE_TELEMETRY` set. Why are calls being refused since we upgraded?**

That behavior belonged to older releases. Before Claude Code v2.1.302, `claude -p` and Agent SDK runs could start in auto mode, where a classifier model reviews calls, if they didn't fetch feature flags. Running on a third-party provider or with `DISABLE_TELEMETRY` were examples of that case.

On v2.1.302 or later, such runs start in Manual mode (`default`) when no permission mode is set, and calls needing approval are denied unless an allow rule, hook, `canUseTool` callback, or `--permission-prompt-tool` approves them. Ask for auto mode explicitly with `--permission-mode auto`, or with your SDK's permission mode option.